Two conditions must both hold before an OAuth token from the `ant` CLI can administer an organization on the Claude API. First, the login has to ask for the permission, since an ordinary `ant auth login` requests no privileged scopes by default. Second, the person signing in needs a role that already holds the permission, because the server won't grant it otherwise. For the organization-administration endpoints, the privileged scope in question is `org:admin`.